Because a 30-day content brief is a decision page rather than prose, the format judged to suit it is the house-style HTML page known as the visual artifact. That reasoning decides what Claude is told to produce when a business owner's stored output preference is "Best for skill." The rule appears among the output instructions of the content-strategy skill, part of Anthropic's Small Business plugin.